While reviewing a colleague's pull request, Tunde notices that every picture their claims-intake service sends to Claude carries an extra field holding an empty object. He wonders whether it changes what Claude sees, and whether deleting it is safe.

That field is `transformations`, an optional object on image content blocks in the Claude Messages API. It configures the transformations that the server applies to an image before the model observes it. Each key names a condition the server transforms images for, such as `oversized_image`, and the value picks which transformation is applied. Any key left out keeps its default behavior.

```json
{"type": "image", "source": {"type": "url", "url": "https://example.com/dent.jpg"}, "transformations": {}}
```

An empty object is equivalent to omitting the field, so Tunde can remove it with no effect. Only a key with a value, like `"oversized_image": "error"`, selects something different.